A multiplayer game studio wants Claude to write dialogue for background characters. Its lobby server is in Go and needs to abandon a request when a player disconnects. Its world simulation is in asynchronous Rust, where the developers prefer errors they can handle by type.

Anthropic ships an official Claude API client for each language. The Go SDK is `github.com/anthropics/anthropic-sdk-go/v2`, latest version `2.27.0`. It uses context-based cancellation, so the lobby server can cancel an outstanding call through a Go context, and it uses functional options. The Rust SDK is the `anthropic` crate on crates.io, latest version `0.5.0`. It is an async client with typed requests and typed errors, which suits the simulation code. The Rust SDK is in beta, a status the studio should weigh when deciding to adopt it.